**Runbook: resuming a listener after a restart (Claude Managed Agents, Python SDK)**

*Use when* the process that was following a Claude Managed Agents session (beta) has restarted and must pick the session up again.

*Background.* Applications deal with a session entirely through events: they watch its stream, send events to direct or interrupt it, and respond when it waits for input. A listener that was offline may have missed some of those events, so recovery combines a fresh stream with the stored history.

*Procedure*

1. Open a new stream before doing anything else. It buffers events while you work on step 2.
2. List the session's full event history and put every ID into a set.
3. If the session uses async tools, find the calls in that history that are still waiting on your answer and answer them.
4. Tail the live stream. Skip any event whose ID is in the set, and add new IDs as they arrive.
5. Watch for `session.error`, the event through which the session reports errors.

```python
with client.beta.sessions.events.stream(session.id) as stream:
    history = client.beta.sessions.events.list(session.id)
    seen_event_ids = {past_event.id for past_event in history}

    for event in stream:
        if event.type == "event_start" or event.type == "event_delta":
            continue  # delta previews aren't enabled on this connection
        if event.id in seen_event_ids:
            continue
        seen_event_ids.add(event.id)
        match event.type:
            case "agent.message":
                for block in event.content:
                    if block.type == "text":
                        print(block.text, end="")
            case "session.status_idle":
                break
            case "session.error":
                error_message = event.error.message if event.error else "unknown"
                print(f"\n[Error: {error_message}]")
                break
```

*Notes.* `client` is the SDK client and `session` is the session to rejoin. The code covers steps 1, 2, 4 and 5; step 3 isn't shown. The error branch checks `event.error` before reading its message and prints "unknown" when it is absent.